**`anthropic-version`: guides updated on September 1, 2026**

`anthropic-version` is a request header used throughout the Claude API. On September 1, 2026, it was added to the guides for the Compliance API, the Claude Enterprise Analytics API, and the Claude Enterprise endpoints of the Admin API, which cover user management and spend limits. Send it on every request to these endpoints.